The maintainer of an open-source charting library has a new version due on Friday. Before then he must tidy several bug reports, look over a contributor's proposed change, find out why last night's automated build broke, and ship the version. He wonders how much of that list one tool can cover.

The key capabilities of the GitHub plugin for Claude Code line up with each item. The plugin supports creating and updating issues and pull requests, which covers the bug reports. It offers code review with AI assistance for the contributor's change. It monitors GitHub Actions workflows and analyzes build failures, which addresses the broken build. Managing releases is on the list as well. All of this happens from Claude Code, which the plugin connects to GitHub through the official GitHub MCP server after he links his GitHub account.